**Q: So this is odd. I'm calling Claude Sonnet 5.5 with adaptive thinking, and the response has a thinking block, but its text is blank. Is that a bug? And does blank mean I'm not paying for it?**

It is not a bug, and you are still paying. On Claude Sonnet 5.5 (`claude-sonnet-5-5`), the `display` setting inside the `thinking` parameter defaults to `"omitted"`. That setting returns thinking blocks, the content blocks that carry Claude's reasoning, with empty text.

Under `"omitted"` you still get the thinking block's signature, and you are still billed for the thinking tokens. If you want readable text in the block, pass this argument in your Anthropic Python SDK request, and the Claude API returns a summary of Claude's thinking:

```python
thinking={"type": "adaptive", "display": "summarized"}
```